The `--` (double dash) in `claude mcp add` marks where Claude Code's own options end when you add a stdio MCP (Model Context Protocol) server, which is a server run as a local process. Options such as `--transport`, `--env` and `--scope` belong before it. Everything after it reaches the server untouched.

```bash
claude mcp add --env KEY=value --transport stdio myserver -- python server.py --port 8080
```

That command runs `python server.py --port 8080` with `KEY=value` in the environment. Leave out the `--`, and Claude Code tries to parse `--port` as one of its own options.